**Q: We don't have device management on our developers' laptops. Can I still push a list of approved and blocked MCP servers to Claude Code from one central place?**

Yes. Server-managed settings let you deliver both lists from the claude.ai admin console. `allowedMcpServers` is the allowlist of MCP (Model Context Protocol) servers that users may connect to, and `deniedMcpServers` is the denylist of blocked ones. To stop users from broadening the allowlist in their own settings, also set `allowManagedMcpServersOnly`:

```json
{
  "allowManagedMcpServersOnly": true,
  "allowedMcpServers": [
    { "serverUrl": "https://*.internal.example.com/*" }
  ]
}
```

Two limits apply. `managed-mcp.json`, the file that deploys a fixed server set, cannot be set through server-managed settings. Also, a Claude Desktop session that starts before the app fetches the server-managed lists can get servers that those lists block.